**Glossary of tool identifiers in Claude Managed Agents**

**`agent_toolset_20260401`.** The type name of the prebuilt Claude Agent toolset. Its suffix, `_20260401`, identifies a version. The toolset is a static resource: when Anthropic changes the underlying tools, the change arrives as a new toolset version, so an agent that names this version gets a known set of tools.

**`mcp_toolset`.** The tool type that gives an agent the capabilities exposed by connected MCP servers. Access is granted per server through the toolset. Calls to these tools are run by Anthropic's orchestration layer, which means that the developer's application has no execution step to implement for them.

**Custom tool.** The tool type whose calls the developer's application handles. Anthropic does not execute a custom tool. The agent asks for the call, and the application does the work and reports back through the two events defined next.

**`agent.custom_tool_use`.** The event that an agent emits when it wants a custom tool called. Receiving the event is not in itself a go-ahead to run the tool.

**`evaluated_permission`.** A value on the `agent.custom_tool_use` event that tells the application whether the call is allowed. The application reads it first and runs the custom tool only if the call is allowed.

**`user.custom_tool_result`.** The event that the application sends after running an allowed custom tool. It carries the result back to the agent and completes the exchange that `agent.custom_tool_use` opened.